**Judge model options**

`claude-haiku-5-5`, `claude-sonnet-5-6` and `claude-opus-5-6` are options for the judge, the model that grades outputs in an eval of a Claude-powered app. `claude-haiku-5-5` is cheap and fast enough to run on every PR. `claude-sonnet-5-6` is a balanced middle. `claude-opus-5-6` is worth its cost when the criteria are nuanced enough that a weaker judge would miss the point. The same choice applies to pointwise and pairwise judges, and the exact model under test should not judge itself.